Managed Agents and per-message effort do not combine. Per-message effort is the Messages API beta (value `mid-conversation-output-config-2026-07-01`) in which a `system` message with empty `content` and an `output_config.effort` level changes the effort for later turns. That mechanism is not available in Managed Agents on Claude Platform. A developer building on Managed Agents has a different control: override the agent's model settings, which sets effort for a session.